**Q: If I make a flowchart with the Whimsical plugin, it only exists inside my Claude chat, right? I'm worried my teammates won't be able to touch it.**

That isn't the case. Everything created with the Whimsical plugin for Claude is saved in your Whimsical workspace, according to its Claude marketplace listing. The word "everything" takes in your flowchart as well as any mind map, wireframe or document made through the plugin. From the workspace, you and your team can continue editing and collaborating on the flowchart, so your teammates can pick it up in Whimsical after the conversation with Claude.